# Code review: a live text view in the TypeScript Claude Agent SDK

**Submitted code**

```typescript
import { query } from "@anthropic-ai/claude-agent-sdk";

let reply = "";

for await (const message of query({
  prompt: "List the files in my project",
  options: {
    includePartialMessages: true,
    allowedTools: ["Bash", "Read"]
  }
})) {
  if (message.type === "stream_event") {
    const event = message.event;
    if (event.type === "content_block_delta") {
      if (event.delta.type === "text_delta") {
        reply = event.delta.text;
      }
    }
  }
}
```

**What is correct**

The option and the filter are right. With `includePartialMessages: true`, the TypeScript Agent SDK wraps each raw Claude API streaming event in an `SDKPartialAssistantMessage`, whose `type` is `'stream_event'`, and places the API event in its `event` field. (The Python SDK calls the same wrapper `StreamEvent`.) The three nested tests follow the required order: separate stream events from other messages, check the `type` of `message.event`, and accept a `content_block_delta` only when `delta.type` is `text_delta`, since those deltas contain the text.

**What must change**

The assignment `reply = event.delta.text` assumes that every event holds the full reply so far. It doesn't. Stream events are raw API events rather than accumulated text, so each delta replaces the previous one in this code and `reply` ends up holding just the last chunk. Extracting and joining the deltas is the caller's job.

**Suggested fix**

Append instead of overwriting, and write each chunk to the terminal so the user sees it immediately:

```typescript
if (event.delta.type === "text_delta") {
  reply += event.delta.text;
  process.stdout.write(event.delta.text);
}
```

If only live display is needed, `process.stdout.write(event.delta.text)` on its own is enough and the `reply` variable can be removed.